A mechanical engineer at a pump manufacturer has three housing designs, each already scored on four criteria, and her manager wants to know how they turn into a single ranking. She uses the trade-study-report skill from the Claude for Manufacturing plugin, which turns a filled-in trade study matrix (criteria, weights, options and scores) into a scored comparison and a decision memo.

The arithmetic happens in Step 3 of the skill's workflow. For each option, Claude multiplies every score by the weight of its criterion and adds the products together. That sum is the option's weighted total, and the options are ranked by it. One condition comes first: the direction of every criterion, lower-is-better or higher-is-better, must be explicit and verified before the totals are computed.